**Shouldn't the SDK refresh my CLI sign-in on its own?**

*I authenticate with `ant auth login`, and I expected the `anthropic` Ruby gem (2.22.0 here) to keep that alive. Instead, Claude API calls start returning 401 after a while.*

Through at least gem version 2.22.0, the Ruby client only reads that sign-in; it never renews it. Run `ant auth status` and look at the `expires` time. Once that moment has passed, the gem's calls fail with a 401.

The sign-in itself remains good, so don't replace it with an API key. Renew it with the `ant` CLI:

```bash
ant models list
```

If that command fails, sign in again:

```bash
ant auth login
```